**Pull request feedback: adding a second EFS bucket on Amazon S3**

*Summary from the author:* "Our subsidiary has its own Anthropic organization and is adopting Enterprise Frontier Safeguards (EFS, beta), where Anthropic writes data to a bucket we own. This change adds its bucket to our current AWS account."

**1. Shared Terraform folder: change requested.** The new bucket is defined in the folder that already manages the parent company's bucket. Several buckets can be connected from one AWS account, but each needs a Terraform folder to itself, or its own CloudFormation stack if you deploy that way.

**2. Reused KMS key: change requested.** Sharing the AWS account across Anthropic organizations is supported. Sharing the key isn't: every organization gets its own bucket with its own KMS key. Confirm which organization you connect, too, since using a bucket ties it to one organization.

**3. Extra bucket for readable data: please drop.** The description proposes a third bucket for Transcripts (readable copies of a prompt and response) and Safety Cases (what our reviewers examine). If the workspace uses both **Sealed Safety Data storage** and **Safety Case and Transcript storage**, pick one bucket for the two settings. A different bucket might not receive Transcripts and Safety Cases, and the save can succeed anyway.

**4. Nightly job that writes a status file: please remove.** The only permitted writes are our team's response files, and those apply only when the bucket receives Safety Cases. Nothing else gets added, and existing contents stay untouched.